**Am I right that the tax-season-organizer example tests the USD 600 limit against everything a contractor got, rather than account by account?**

Yes. The year-end 1099 worked example for tax year 2024 in the tax-season-organizer skill, from Anthropic's Small Business plugin, applies the USD 600 threshold to the contractor's combined total across payment sources. The sample contractor Bob Nguyen shows the effect. He was paid USD 550 in QuickBooks and USD 480 in PayPal, each under USD 600, and QuickBooks alone showed him as not 1099 eligible. Added together the payments come to USD 1,030, so the example flags him with "Combined > USD 600" and marks a 1099-NEC as required. The resulting list is prepared for an accountant's review and is labeled as not tax advice.